**Decision guide: which Zoom Phone surface fits the request**

The build-zoom-phone-integration skill, part of the partner-built Zoom plugin in Anthropic's knowledge-work-plugins repository, contains a routing guardrail that matches a user's need to a way of integrating with Zoom Phone. It can be worked through as a series of questions.

**Does the user need softphone behavior embedded in a web app?** Use Zoom Phone Smart Embed.

**Does the user need call records, analytics or automation?** Use the Zoom Phone REST API together with webhooks. The skill lists scenarios on those themes: moving call analytics from legacy call logs to call history/call elements, and admin automation of the call-handling settings for users, auto-receptionists and call queues.

**Does the user need click-to-dial or SMS launch from an external UI?** Use URI schemes. The guardrail names two of them:

```
zoomphonecall://
zoomphonesms://
```

**Does the request combine Zoom Phone and Contact Center?** Chain with the plugin's contact-center skill.

Once the surface is chosen, other skills in the Zoom plugin take on supporting topics:

| Topic | Skill to chain with |
|---|---|
| OAuth setup and token lifecycle | oauth |
| Phone and account resources via REST | rest-api |
| Event delivery and signature validation | webhooks |
| Contact Center blended journey | contact-center |

A user who asks for call analytics, for example, is routed to the REST API and webhooks, and the rest-api and webhooks skills cover the resource access and event delivery.